**Unfamiliar lines in a runner's log**

Amara is on call for a publishing company when a Claude Code runner stops picking up work. Its log holds wording that isn't in her notes. A runner that registers or polls through the self-hosted Agent Proxy can log either of these:

```text
on the way through the self-hosted agent proxy at
refused the connection (no readable reply)
```

Both call for the checks used when a runner can't reach the proxy:

* **Connection**: the proxy is running, and this runner resolves its host name and reaches its port.
* **TLS**: the port is the proxy's TLS port, `tls.crt` or a TLS terminator's certificate names the host in the proxy's address and is unexpired, and the runner trusts both certificate authorities (CAs).
* **Files**: each CA or client certificate file is valid PEM, and the client key matches the client certificate.